Leila keeps a main clone of `acme/payments` plus two Git worktrees for side projects. An alert link opens Claude Code in one of the worktrees, and she cannot tell why that folder won.

The alert holds a Claude Code deep link, a `claude-cli://` URL, with `repo=acme/payments`. Each time `claude` runs in a Git repository, Claude Code records that directory's path against the repository's GitHub `owner/name` slug, and it tracks clones and worktrees separately. The `repo` parameter opens whichever clone or worktree she most recently ran `claude` in, which was the side project. The welcome header shows the path that was picked, so she can confirm it on launch. To have the link open her main clone, Leila runs `claude` there, making it the most recent.